Splitting traffic across workspaces is how an organization on Claude Platform on AWS covers a batch summarization job while leaving a prototype chatbot uncovered. The split is necessary because coverage inside a workspace is total: all models and all requests are included. The covered workspace can't be the Default Workspace, which is unable to use the feature. That feature is Enterprise Frontier Safeguards (EFS), a beta.